**Some of our skills never appear under skill activity types**

*We filter Claude's compliance activity feed on the skill events, and one skill that gets updated constantly has no version or override history. Where did it go?*

Check whether that skill works as a plugin. In `GET /v1/compliance/activities`, such skills are recorded under plugin activity types, and the matching skill types are not written for them. The substitutions are these:

- A new version is logged as `claude_plugin_version_created` rather than `claude_skill_version_created`.
- A change to the served version (the one members get) is logged as `claude_plugin_served_version_updated` rather than `claude_skill_served_version_updated`.
- An administrator allowing a version despite its security scan, or that allowance being revoked, is logged as `claude_plugin_security_scan_override_updated` rather than `claude_skill_security_scan_override_updated`.

Add the three plugin types to your `activity_types[]` filter.